Chat replies work in a home-renovation estimator, yet its new feature for uploading floor plans fails with HTTP 403 using the same token. The developer has restarted the service twice to get a fresh token, with no change.

The service signs in through Workload Identity Federation, where a federation rule turns an identity provider's JWT into a short-lived Anthropic access token. The rule's `oauth_scope` determines which Claude API endpoints that token can call, and a request outside the scope returns 403. Five scopes exist: `workspace:developer`, `workspace:inference`, `workspace:manage_tunnels`, `org:admin`, and `flagged_messages:read`.

The `scope` field of the `POST /v1/oauth/token` response shows what was granted. Here it reads `workspace:inference`, which covers Messages, Models, and the OpenAI-compatible chat endpoint but does not cover Files. A rule with `workspace:developer` includes Files in the rule's workspace.